`inference.provider` and `inference.gateway.format` together decide how a self-hosted Claude Managed Agents server talks to a model gateway, a service you run that receives the server's model calls. Leaving the provider at its default, `anthropic`, and setting `ANTHROPIC_BASE_URL` is one option. The other three set the provider to `gateway` and pick a format: `anthropic-messages` for Claude API requests, `bedrock-invoke` for Amazon Bedrock's InvokeModel format, or `vertex-raw-predict` for the `rawPredict` format of Claude Models on Google Cloud (Google managed). Which one fits depends on the requests that your gateway accepts.